**Is there a dedicated error type, something like "ramp_limit_error", that I can catch from the Claude Messages API?**

No separate type exists for it. A ramp limit, which caps how fast your organization's token usage on a model can grow, produces an HTTP 429 with the error type `rate_limit_error`, exactly as an ordinary rate limit does. The distinguishing value sits one level deeper: on the Messages API, `error.details.error_code` is `ramp_limit_exceeded` for a ramp limit. Match on the status and type to catch both cases, then branch on that code. When it signals a ramp limit, wait at least the seconds given in the `retry-after` header and slow the growth of your traffic.